**I keep mixing these up. When do I pass `name`, when `server_name`, and when both, to point at a tool I'm adding or removing?**

It depends on what you're pointing at. In the Claude Messages API's mid-conversation tool changes, each `tool_addition` or `tool_removal` block has a `tool` field, and three reference types can fill it:

| Target | Reference type | Fields |
| --- | --- | --- |
| A tool declared in `tools` | `tool_reference` | `name` |
| One MCP connector tool | `mcp_tool_reference` | `server_name` and `name` |
| An entire MCP toolset | `mcp_toolset_reference` | `server_name` |

A declared tool therefore looks like `{"type": "tool_reference", "name": "get_weather"}`. The feature is in beta, needs a beta header (`inline-tools-2026-09-15` where your platform accepts it), and works on models that support mid-conversation system messages, such as `claude-opus-5-6`.